**Q: My understanding is that an MCP tool's `structuredContent` always has to be an object, so a list needs a wrapper. Still true?**

That rule no longer holds as of Model Context Protocol revision 2026-07-28, the first revision to allow `structuredContent` (the JSON data a tool returns next to its text) to be a top-level array. In the Rust weather server built on the `rmcp` crate, the `get_alerts` tool declares a vector of its `Alert` struct as the output schema:

```rust
#[tool(
    description = "Get weather alerts for a US state.",
    output_schema = schema_for_output::<Vec<Alert>>()
)]
```

Declaring `Vec<Alert>` makes `structuredContent` a JSON array of alerts directly, with no object wrapped around it. Revisions earlier than 2026-07-28 did not allow this shape.